**I paused an agent for about two minutes on Kubernetes, then unpaused. Did that give its sessions a fresh retention period?**

Possibly not. In self-hosted Claude Managed Agents on Kubernetes, the days of `dispatcher.retentionDays` restart from zero only if the dispatcher recorded the pause. The dispatcher checks every 5 minutes, so a two-minute pause can fall between checks. It also records a pause only while `dispatcher.retentionDays` is above `0`.

For a deliberate reset, have an administrator send an update session request with no changes to each session that is idle or `paused`. With a paused agent, wait for `paused` and send them just before the unpause. If you aren't on the latest release, also check whether this setting can delete files during a pause.